The `agent` field of a thread in a Claude Managed Agents (beta) multiagent session reads `{"type": "advisor", "model": ...}` when that thread is an advisor thread, one spawned so that the primary thread can consult an advisor model mid-turn. The `model` value is the advisor model that was configured on the agent, and `parent_thread_id` points to the primary thread. Such threads are included in the session's thread list, yet they do not count toward the 25-child-thread limit.